Months after setup, a deputy general counsel realizes that some of his interview answers are out of date, and he has also connected Slack since then. He doesn't want to start over unless he has to.

In Anthropic's privacy-legal plugin (claude-for-legal repository), the answers live in the practice profile, a plain text file he can read and edit directly:

```
~/.claude/plugins/config/claude-for-legal/privacy-legal/CLAUDE.md
```

Editing suits a quick change. The cold-start-interview skill offers three other routes:

```
/privacy-legal:cold-start-interview --redo
/privacy-legal:cold-start-interview --redo <section>
/privacy-legal:cold-start-interview --check-integrations
```

The first runs a full re-interview, the second re-interviews one part, and the third re-checks what is connected. He can also say something like "update my playbook to prefer X" or "change my escalation threshold to Y", and the relevant skill will write the change.